**Five Email Templates on a Timeline, From 7 Days to 30**

The email-sequence skill in Anthropic's Marketing plugin assigns each template an email count and a duration. Five of them are arranged here from shortest to longest.

**7-10 days: event follow-up (3-4 emails).** A thank you with key takeaways or recordings goes first. A resource roundup from the event, a related offer or next step, and a feedback survey follow.

**10-14 days: re-engagement (3-4 emails).** The sequence says "We miss you" with a compelling reason to return, then reminds recipients of the value they are missing. An incentive or exclusive offer leads to a last chance with a clear deadline.

**2-3 weeks: product launch (4-6 emails).** A teaser or pre-announcement precedes the launch announcement with full details. Next come a feature spotlight or use case, social proof and early results, a limited-time offer or bonus, and a last chance or reminder.

**3-4 weeks: lead nurture (4-6 emails).** Value-first educational content opens the series, followed by pain point identification, solution positioning with proof, and social proof and results. A soft call to action (trial, demo, resource) comes before a direct one (buy, book, sign up).

**30 days: win-back (3-5 emails).** A friendly check-in asks what went wrong. Later emails cover what is new since the recipient left, a special offer or incentive to return, and a feedback request even if they do not come back. The sequence ends with a final goodbye that leaves the door open.

Product launch and lead nurture share a count of 4-6 emails, though lead nurture spreads them over more time.